# Questions from Claude Code plugin maintainers

**A user installed our plugin from npm and got `npm did not load the script that saves it`. What should we tell them?**

Ask two things. First, are they on npm 7 or later on Node.js? If not, they need to move to it. Second, does a script wrap npm on their machine? Such a wrapper has to pass on the `NODE_OPTIONS` value that it receives, so the user should change it to do that.

**Claude Code says `hooks.json declares PreToolUse/PermissionRequest`. What do we change?**

Edit the plugin's `hooks.json` so that the hook events, such as `PreToolUse` and `PermissionRequest`, sit under a key named `hooks`.

**Where does a `${user_config.*}` reference cause a plugin error?**

Claude Code reports one in three places: an MCP server's `headersHelper`, a plugin monitor's command, and a shell-form command. The wording identifies the place. The MCP case, for example, reads `headersHelper for MCP server '<name>' references ${user_config.*}`, and the monitor case reads `Monitor "<name>" from plugin <plugin> references ${user_config.*} in its command`.

**A connection failed a moment ago, and now Claude Code won't try it. Is it stuck?**

Check for this message:

```text
Skipping connection (recent failure cached; retries automatically in 15 min, or edit the plugin config to retry now)
```

Claude Code has cached the recent failure and will retry without help in 15 minutes. To get a new attempt sooner, edit the plugin config.